**Who must respect a site's limits on automated access**

If a website or app restricts automated access, complying with that restriction, and with the rest of its terms, falls to the person whose widget uses the service. Some sites also request a credit, and for some of these the data provider is named on the widget's page. Both points apply to custom home screen widgets made with Claude for Android, which Pro, Max, and Ultra plans have in beta.